**Q: When my organization attests to a control in Security posture, is that saved as one record, or is the written note kept apart?**

Anthropic stores it in two parts. A Security posture attestation records how your organization stands on a security control, and for each control Anthropic stores the latest attestation as its fields and its comment. The fields are the structured details, such as the control and the value chosen (Completed, Accepted risk, or Failed). The comment is the written answer saved when the Security posture page in claude.ai asks a question during attestation. The split matters because some rules differ between the two parts. With customer-managed encryption keys (CMEK), for example, the comment is encrypted with your key and the fields are not.